Container expiration problems in programmatic tool calling have two remedies: send each tool result back as soon as you can, and consider making the tool itself execute faster. Programmatic tool calling is the Claude API feature, requiring code execution tool version `code_execution_20260120` or later, in which a script written by Claude calls your tools and pauses for their output. That pause is limited, as the script gives up on a result after about 4 minutes. The paused response's `expires_at` timestamp falls after this timeout and should not guide your timing.